**Where can I compare all the Claude models side by side?**

*I'm brand new to the Claude API. I need the exact string that identifies each model, how much text each one can take in, and a rough idea of which are faster. Is that in one place?*

Yes, on the Models Overview page:

```
https://platform.claude.com/docs/en/about-claude/models/overview.md
```

It covers all Claude models and gives their current model IDs (the identifying strings you asked about), their context windows (how much each can take in), their pricing, and their comparative latency, which answers your question about speed. Because this platform.claude.com docs URL ends in `.md`, it returns Markdown, so a web fetch tool or `curl` can read it.